Chart conventions such as ranking bars by value or dropping the legend for a single series suit most data, but not all of it. The graphing skill in the claude-tag-data-viz plugin (repository anthropics/claude-tag-plugins on GitHub) therefore frames them as the defaults of good charts and tells Claude to depart from them when the data argues for doing so. The skill collects these defaults under the title "Judgement, not flags".